**Q: With `ClaudeSDKClient` in the Python Claude Agent SDK, can I just call `client.query()` twice in a row and read the answers afterward? I want a distinct answer for each question.**

For a distinct answer per question, alternate sending and reading. Call `client.query()` with the next message only after the `receive_response()` loop for the previous one has ended:

```python
import asyncio

from claude_agent_sdk import ClaudeSDKClient, ResultMessage


async def main():
    async with ClaudeSDKClient() as client:
        await client.query("Explain in two sentences what a message queue does.")
        async for message in client.receive_response():
            if isinstance(message, ResultMessage):
                print(f"Response 1 finished: {message.subtype}")

        await client.query("Give one example.")
        async for message in client.receive_response():
            if isinstance(message, ResultMessage):
                print(f"Response 2 finished: {message.subtype}")


asyncio.run(main())
```

This ordering makes the second message wait for the first response's result message, which is the condition for getting separate responses. Both questions still go to the same session, since they share one open client.